`tasks_comment:read` and `tasks_comment:read:admin` are Zoom's classic OAuth scopes for reading comments on tasks, and both are associated with "Get a task's comments". `tasks_comment:write` and `tasks_comment:write:admin` are the matching write scopes, each associated with "Add a comment to task" and "Delete a task's comment". The classic scopes reference in the Zoom plugin of Anthropic's knowledge-work-plugins repository is where these four are listed.